**`account_migration_*` and `account_deleted` activity types**

`account_migration_started`, `account_migration_completed` and `account_migration_failed` are Claude Compliance API activity types, listed by `GET /v1/compliance/activities`, that follow a personal Claude account's migration into the organization. The started event means the account's data, including conversations, projects and files, is being moved from the member's personal account. The completed event means the migrated data is now part of the organization, and the failed event means the migration did not complete. `account_deleted` is different: it records a user-initiated, self-service account deletion.